Artifacts, in the Claude sidebar, offers a second way to begin a Claude Slides deck besides asking for one in a conversation. Open Artifacts, start a deck under Make something new, and a conversation opens. Describe the deck you want in that conversation, including what it's for and who will read it.